Coming from other Terraform providers, Samir expects an on/off setting to be `true` or `false`. At his agricultural sensor startup, he needs to say whether a Claude Managed Agents agent may define helper agents on the spot, and he cannot find a Boolean for it.

The `anthropic_beta_agent` resource of the Anthropic Terraform provider uses nested attributes here. Under `multiagent.multiagent_20261001`, `inline_agents` appears in both `subagents.enabled`, for agents defined when spawning session threads, and `workflows.enabled`, for agents defined by a workflow run's plan. In both places it is set through the optional nested attribute `disabled` or `enabled`. Each is an empty block with no fields, written as `{}`:

```terraform
multiagent = {
  multiagent_20261001 = {
    subagents = { enabled = { inline_agents = { enabled = {} } } }
    workflows = { enabled = { inline_agents = { disabled = {} } } }
  }
}
```